**Q: What caching setup does the MCP Inspector expect for a Server Card? Also, my Consistency check got skipped.**

The **Caching** group of **Server Card Hosting Checks** (web client, Inspector 2.21.0 and later) looks for three things when your Server Card, the JSON document describing a remote MCP server, is served:

- this header:

```
Cache-Control: public, max-age=3600
```

- an `ETag`
- a `304` response on revalidation with `If-None-Match`

A different `Cache-Control` is graded as a warning.

**Consistency** reports the card's differences from the live connection, so it is skipped when nothing is connected. Connect to the server, then click **Run hosting checks** in the Server Card section of **Connection Info** to include it.